The agent form for Claude Managed Agents in the Claude Console includes allow-list and block-list controls for the web tools, `web_search` and `web_fetch`. These lists correspond to the `allowed_domains` and `blocked_domains` filters. Two other web tool settings are edited elsewhere: `user_location`, which applies to `web_search`, and `max_content_tokens`, which applies to `web_fetch`, are both set in the agent's **Raw** view.